API tracing reaches activity on Claude Platform that SDK tracing by itself leaves out of OpenTelemetry traces. It captures every model run within a request and the turns of Managed Agents. It also captures two kinds of tools that the Claude API runs: server tools and MCP connector tools. A setup that combines API tracing with Anthropic SDK tracing includes all four as well.